At a hotel booking startup, Amara is writing the setup script for the company's Anthropic organization. Every backend service is meant to get an account entry of its own, and the script should finish by printing all such entries so that she can spot any that are missing.

Service accounts in the Anthropic TypeScript SDK are found under `client.organization.serviceAccounts`. Calling `create({ ...params })` sends POST /v1/organizations/service_accounts and returns a `ServiceAccount`. Calling `list({ ...params })` sends GET /v1/organizations/service_accounts and returns a `ServiceAccountsPageCursor`. The TypeScript property is written in camel case as `serviceAccounts`, whereas the URL segment uses an underscore, `service_accounts`.

```ts
// ServiceAccount
const account = await client.organization.serviceAccounts.create({ ...params });

// ServiceAccountsPageCursor
const accounts = await client.organization.serviceAccounts.list({ ...listParams });
```